An online furniture retailer has an internal tool that shows who changed Claude's settings in its support Slack channels. The tool's developer knows that a channel was reconfigured last month, yet the history has no entry for it. Several of the tool's own API calls are missing too.

The Activity Feed records Claude Tag changes only while the Compliance API is on for the organization. Changes made before it was first turned on, or while it is off, leave no event, so the developer should compare the gap with the dates when it was on.

Some requests to the Claude Tag API (beta, Claude Enterprise only) never produce an event:

* `GET` requests
* Requests that change nothing, unless they send a secret
* Requests refused before anything is stored

A script that resends identical settings without a secret therefore adds nothing to the feed.